Giving a research subagent its own set of permitted sites works only when the coordinator agent permits those sites as well, because allow-lists intersect in Claude Managed Agents multiagent sessions (beta). If the coordinator allows just `docs.example` and the subagent allows just `news.example`, the lists are disjoint. The subagent keeps its `web_search` or `web_fetch` tool, yet no call succeeds, and each one ends in `url_not_allowed`. The remedy is to keep each roster agent's `allowed_domains` within the coordinator's.